**The input side of a Claude API request: what is resent and what accumulates**

Input tokens in a Claude API application come from two kinds of material: content that the code attaches to every request, and content that grows as a conversation or agent loop proceeds. A cost profile drawn from the request-building code examines both.

The first object of study is the *prefix*, meaning the system prompt and the tool schemas. Two properties are recorded. One is size. The other is stability: whether dynamic values such as timestamps or request IDs are interpolated into the text, as in this system prompt template:

```
You are a travel booking assistant.
Current time: {timestamp}
```

Repeated material comes next. An application may inline documentation or an entire manual into each call, and the profile notes when it does. Tool definitions raise two separate questions: how many tokens the schemas occupy, and whether each request needs every tool it is given. A booking assistant that sends its refund tools along with a simple flight search answers the second question with no.

Growth is a property of agent loops, in which the model calls tools over several turns. The profile records how many turns deep the loop runs and whether bulky tool results, such as long search listings, pile up across those turns.

Prompt caching is examined in two parts as well. The code shows whether requests already carry `cache_control` breakpoints. The usage fields `cache_read_input_tokens` and `cache_creation_input_tokens` show what caching does in practice. The real cache hit rate is read by setting `cache_read_input_tokens` against uncached input.